**Checklist: copying an old prompt caching snippet into current Claude SDK code**

Older prompt caching examples reach the feature through a beta path on the client. Prompt caching, which lets the Claude Messages API resume from a stored prompt prefix, is available on `client.messages` without the beta prefix. Run these checks before using a snippet you found or inherited.

1. **Search Python code for `beta.prompt_caching`.** A call to `client.beta.prompt_caching.messages.create(**params)` typically fails, after an SDK upgrade or in an outdated example, with `AttributeError: 'Beta' object has no attribute 'prompt_caching'`. Change it to `client.messages.create(**params)`.

2. **Search TypeScript code for `beta.promptCaching`.** The same two causes typically produce `TypeError: Cannot read properties of undefined (reading 'messages')`. Replace `client.beta.promptCaching.messages.create(/* ... */)` with `client.messages.create(/* ... */)`.

3. **Confirm that `cache_control` is present.** Moving to `client.messages` does not itself enable caching, because the Messages API is opt-in. The field goes at the top level of the request (automatic caching) or on individual blocks (explicit breakpoints).

A corrected Python call using the top-level form looks like this:

```python
client = anthropic.Anthropic()

response = client.messages.create(
    model="claude-opus-5-6",
    max_tokens=1024,
    cache_control={"type": "ephemeral"},
    system="You are an AI assistant tasked with analyzing literary works.",
    messages=[
        {"role": "user", "content": "Analyze the major themes in 'Pride and Prejudice'."}
    ],
)
print(response.usage.model_dump_json())
```

4. **Read the usage.** The `cache_creation_input_tokens` field counts tokens written to the cache, and `cache_read_input_tokens` counts tokens retrieved from it.